When the **Runs for** setting of Claude Code's PR Steward is **Listed users only**, adding a username is one thing to do if setup reports that the feature is unavailable. The other is to review the requirements for PR Steward. Both steps answer the same message on the **Claude Ship** page at https://claude.ai/admin-settings/claude-ship, which reads "PR Steward isn't available for your organization."